**I'm new to agent skills and was looking at the `backend-conventions` one in anthropics/terraform-provider-anthropic for ideas. Does it say anything about how the agent should commit its work or open pull requests?**

It does, in the last two lines of its `SKILL.md` file:

```
- Commits follow Conventional Commits; one logical change per PR.
See CHECKLIST.md before opening a pull request.
```

Commits are to follow the Conventional Commits format, and each pull request (PR) should contain a single logical change. The skill also points the agent to a second file, `CHECKLIST.md`, which it should consult before it opens a pull request. This sample skill is part of the repository's `coding-agent` example for Claude Managed Agents, where it serves as house rules for a backend monorepo.